**Q: A sample I'm adapting reads `ZOOM_SDK_KEY` and `ZOOM_SDK_SECRET`. I assume those are older names and I should switch to the longer ones?**

That's right. The Zoom plugin's Video SDK environment variable reference, in Anthropic's knowledge-work-plugins repository, notes that some older samples use `ZOOM_SDK_KEY` and `ZOOM_SDK_SECRET`, and it says to prefer the explicit `ZOOM_VIDEO_SDK_*` names. In its table those names are `ZOOM_VIDEO_SDK_KEY`, for Video SDK app identity, and `ZOOM_VIDEO_SDK_SECRET`, which is server only and used for token/signature generation:

```
ZOOM_VIDEO_SDK_KEY=your_key
ZOOM_VIDEO_SDK_SECRET=your_secret
```

Both values come from Zoom Marketplace, under the Video SDK app's App Credentials.